`service_tier` is a Messages API request parameter on the Claude API that controls which service tiers (a legacy feature) a request may use. It accepts two values. `"auto"`, the default, uses Priority Tier capacity if available and falls back to your other capacity if not. `"standard_only"` uses only standard tier capacity. Priority Tier needs an existing commitment, which is no longer sold. With the Python SDK:

```python
client = anthropic.Anthropic()

message = client.messages.create(
    model="claude-opus-4-8",
    max_tokens=1024,
    messages=[{"role": "user", "content": "Hello, Claude!"}],
    service_tier="auto",
)
```